**Decision guide: whether to use Claude's citations, and for which document format**

This guide covers two choices for developers using Claude on Google Cloud's Vertex AI. Citations are the references Claude returns to identify the passage in a supplied document that supports an answer.

**First choice: does the application need citations?** Treat them as essential if any of these holds:

- People relying on the answers must check their accuracy.
- The documents involved are sensitive or important.
- Being transparent about sources builds trust in the application.
- Readers may want to go on to the original material.

**Second choice: what location information does the format give?** Citations work with PDFs and with plain text, and the two report position differently.

| Document format | Location in the citation | What the application can show |
|---|---|---|
| PDF | `start_page_number` is the page where the cited text begins, and `end_page_number` is the page where it ends | The pages to consult |
| Plain text | A `CitationCharLocation` object with character positions within the text | A highlight on the exact sentences or paragraphs referenced |

An article that already exists as a string needs no conversion to PDF in order to be cited. It can be sent as plain text with this Python document block:

```python
{
    "type": "document",
    "source": {
        "type": "text",
        "media_type": "text/plain",
        "data": article_text,
    },
    "title": "earth article",
    "citations": { "enabled": True }
}
```

A plain text document yields character positions in place of page locations, so an interface built around page numbers needs a different display for it.